An IT administrator wants staff to see the company's own note before they install a Claude Code plugin, and wants to restrict marketplaces that come from local folders. Claude Code 2.1.69 covered both. In managed settings, `pluginTrustMessage` appends organization-specific context to the plugin trust warning shown before installation. In `strictKnownMarketplaces`, the new `pathPattern` matches file and directory marketplace sources by regular expression, working alongside the `hostPattern` restrictions. Her company is on the Team plan, so a third change applies to her too: policy limit fetching, such as remote control restrictions, was added for Team plan OAuth users, where it had been for Enterprise only.